**Q: I'm new to the Compliance API and want to add up how much data gets exported from Claude artifacts. Does the feed report file sizes, and in what unit?**

Yes. A `claude_artifact_exported` activity from `GET /v1/compliance/activities` has a numeric `size_bytes` field, which gives the size of the exported file in bytes. Convert it yourself if you want kilobytes or megabytes.

When the size isn't known, the value is null. Treat that as unknown rather than as zero, and track such records separately from your total. A simple sum can also mislead for two other reasons: one export can record more than one activity, and some exports by an artifact's code are not recorded.

```json
{
  "type": "claude_artifact_exported",
  "export_format": "pdf",
  "size_bytes": null
}
```